# Troubleshooting: A Slow MCP Tool Call Goes Silent or Loses Its Result

**Symptoms.** A client calls a slow tool on a Model Context Protocol (MCP) server and nothing comes back. Alternatively, the work finishes but the result is dropped before the client has it.

**Why a progress token does not settle the question.** As SEP-1686 (created 2025-10-20) described the protocol of its time, a progress token on a tool call let the host application receive status updates as notifications. The client could not make an explicit status request. A call might have been dropped on the server, and the client had no way to know whether any response or notification was still on its way.

**Why retrying hurts.** The same proposal observed that a completed call's result could not be fetched afterward. Calling the tool a second time was the only recovery from a dropped result, which is undesirable when a tool takes minutes or longer.

**The mechanism designed for this.** SEP-1686 added the task primitive along with a task ID. A client uses the task ID to query the task's state while work proceeds and to obtain its results later.

**If a late query fails.** Consider how long ago the task completed. Queries are possible only up to a duration after completion that each server defines for itself.

**If behavior differs from the proposal.** SEP-1686 records the experimental tasks feature as shipped in the `2025-11-25` specification and does not reflect later changes to the protocol. Compare the behavior against the current specification and its changelog, which hold the authoritative requirements.